Content that Claude read before its Microsoft Purview label was blocked remains in existing chats; the block stops Claude from opening that content only once the change takes effect. For the Microsoft 365 connector the delay is usually 30 minutes or less, while an add-in for Excel, PowerPoint, Word, or Outlook may need a reload or reopen. This timing describes edits to the list in sensitivity label blocking, an Enterprise-plan beta.